**Q: My custom system prompt has grown very long. What's the right way to hand it to the Python Agent SDK?**

Save it to a file and have the SDK load it, instead of passing a string. The Python Claude Agent SDK accepts a file form of `system_prompt`, called `SystemPromptFile`, with your file's path in `path`:

```python
options = ClaudeAgentOptions(
    system_prompt={"type": "file", "path": "..."}
)
```

The string form is risky for large prompts because the Python SDK passes the string to the CLI subprocess as a single command-line argument. If it exceeds the operating system's argument-length limit, the process fails to spawn and no API request is sent. On Linux, that failure shows up as `Argument list too long`.